**Q: How does Claude Code match local, command-launched MCP servers against the allowlist? Is the package name enough?**

The package name alone isn't enough. With `allowedMcpServers` set, a stdio server must match a `serverCommand` entry exactly, meaning every argument in the same order. Take this entry:

```json
{ "serverCommand": ["npx", "-y", "@modelcontextprotocol/server-filesystem", "."] }
```

A server that drops `-y` or appends `--flag` doesn't match it. The server's `env` block is not part of the comparison.

Names work as a fallback only: a `serverName` match counts for a stdio server when the allowlist has no `serverCommand` entries at all. After you add the first `serverCommand` entry, each stdio server subject to the allowlist check needs a listed command.